**I run Fable as my main model in Claude Code. Could Opus give it a second opinion as the advisor?**

It can't. Claude Code doesn't apply an Opus or Sonnet advisor to a Fable main model. The advisor, a deprecated feature where Claude consults another model at decision points, must rank at or above the main model, and only Fable models qualify here. What you can choose depends on your version:

| Main model | Accepted advisors |
| - | - |
| Fable 5 | Fable 5.2, Fable 5.1, or Fable 5 |
| Fable 5.1 | Fable 5.2 or Fable 5.1 |
| Fable 5.2 | Fable 5.2 |

An older Fable never advises a newer one. All of these need Fable access.